The `Artifact` action `read` is the first step when a Claude for Manufacturing skill updates an existing live dashboard on a later run. The skill calls `read` with the dashboard URL and then publishes with the same `url`, which updates the page in place. According to the plugin's `live-dashboard.md`, a publish without the prior read is refused.